**Q: Found a remote MCP server that looks handy. Anything to check before I point Claude at it?**

Yes: decide whether you trust it. A remote MCP server is a service that gives Claude remote access to tools over the MCP protocol, and you should connect the Claude API's MCP connector only to servers you trust. Two things need review for every server before the connection is made: its security practices and its terms. Do this per server, since clearing one company's server tells you nothing about another's. The same check applies to the example servers in Anthropic's documentation, because those are third-party services that Anthropic does not own, operate, or endorse.